An engineering director is deciding whether to hand hard work to a newer AI model, and she wants to hear from someone who has built on several generations of it. One such account is Anthropic's customer story "Working at the frontier: Why Base44 trusts Claude Fable 5 with their most challenging engineering work," dated July 15, 2026. It featured Yoav Orlev, Head of Product at Base44, a vibe-coding platform for building applications and websites. Orlev joined Base44 as its first employee and had seen his team build on every Claude model since Sonnet 4. The story set out why he thought Claude Fable 5 was the first model that reasons about software the way a senior engineer would, and what that freed the rest of his team to build.